Two entries in the example Python list `details_to_extract`, which directs Claude's summary of a sublease agreement, cover who is involved and what is paid when. The parties entry names three roles: sublessor, sublessee, and original lessor. The term-and-rent entry names four values: start date, end date, monthly rent, and security deposit. The excerpt below shows those entries without the list's other four.

```python
details_to_extract = [
    "Parties involved (sublessor, sublessee, and original lessor)",
    "Term and rent (start date, end date, monthly rent, and security deposit)",
]
```